**Case Note: Hanwha Solutions and Claude Desktop**

Anthropic's announcement of June 22, 2026 about Claude Desktop quoted one customer, Sarang Oh, Analytics/AI Team Leader at Hanwha Solutions:

"We rolled out Claude Desktop fast through our existing cloud environment — no separate vendor contract. Our own LLM Gateway let one team deploy it to hundreds of users worldwide, with no heavy infrastructure build-out."

By Oh's account, a single team handled a deployment that reached hundreds of users around the world, relying on the company's own LLM Gateway and the cloud environment that it already had.

The announcement itself concerned what customers on three providers now receive. Organizations using Claude Desktop through AWS, Google Cloud, and Microsoft Foundry had previously been limited to Claude Cowork and Claude Code. As of that date they have chat too, with all three in one app.

For IT teams, Anthropic said, this means keeping inference inside their own environment across products. They can deploy Claude Desktop to the whole organization with per-user single sign-on (SSO), policy templates for mobile device management (MDM), an offline installer option, and a Microsoft 365 connector that is able to run entirely on the device.

Administrators planning a rollout of their own have two places to begin. One is Anthropic's deployment guide, which covers SSO, policy templates, and pre-rollout validation. The other is the customer's account team, which can be contacted for help with planning.